A ferry operator's developer has been handed a one-line ticket: stop Anthropic's staff from reviewing flagged traffic in the production workspace. He wants to know what the ticket will break.

The setting is Anthropic Human Review on Claude Platform, under which a small Anthropic team can review what automated safety monitoring finds. Four features depend on it:

- **App Attest** doesn't work in a workspace with review off.
- **Claude Managed Agents dreams** stop in that workspace.
- **Claude Managed Agents sessions**, new and existing alike, can stop.
- **The Batch API** can't be used there if the organization has a Legacy Zero Data Retention (ZDR) arrangement.

He should search the ferry app's code for all four before an Organization Admin changes the setting on the Data retention page (platform.claude.com/data-controls/retention).